Claude Managed Agents delivers an advisor's advice as thread events on the session's event stream. The advisor, a beta feature set in the agent's `multiagent` block, is the model that the session's primary thread consults mid-turn. Its guidance does not come back as `advisor_tool_result` blocks in the response, which is the form that the Messages API uses.